A ferry-timetable assistant creates a dedicated Claude workspace by script for each operator that keeps safety data in its own bucket. For one operator, the call comes back with an unfamiliar code, and the developer has wrapped it in a retry loop while hunting for a mistake in the request.

The code is `baa_confirmation_required`, a response that the Admin API can return when a platform creates a customer-linked Enterprise Frontier Safeguards (EFS) workspace on Claude Platform. It calls for a change of tool: the workspace gets created in the Claude Console instead of through the API.

The developer has the script stop on that response and hand the job to an Organization Admin. On the Workspaces page, the admin follows **Create workspace** and selects **Use this workspace exclusively for one of your customers**, **Enterprise Frontier Safeguards**, the operator's bucket for both storage settings, and any key.